The executive director of a small literacy charity hears that a peer organization put Claude in front of its whole staff very quickly. At her charity, only the grant writers use it so far, and she asks her administrator, Devon, whether they have fallen behind schedule.

Devon can point to the Claude for nonprofits partnership success guide for admins, which says plainly that implementation has no "right" timeline. It recognizes two approaches as valid. An organization may move fast toward adoption across the whole organization, or it may proceed in a measured way, department by department.

The charity's start with grant writers is the second approach. Devon can keep that pace and still follow the guide's four self-paced phases, which are Foundation, Activation, Acceleration and Expansion, at the speed that suits the team.